CodeRabbit moved from a pay-as-you-go Vercel plan to a committed one through Claude Marketplace. It funded the upgrade from its recently expanded Anthropic commitment, and with the budget already approved, the deal closed within a week. Blair Pierson, CodeRabbit's Head of Global Partnerships, said the value was flexibility, and that CodeRabbit can deliver the same value to its own customers directly on Claude Marketplace. Anthropic reported the deal on September 23, 2026.